**The cold-start interview**

The cold-start interview is the first-use setup of the Commercial Counsel plugin in Anthropic's claude-for-legal repository. It is conversational, takes about ten minutes, and is run or re-run with:

```
/commercial-legal:cold-start-interview
```

The interview asks about playbook positions, escalation rules and "the thing that makes you groan when it hits your desk." Afterward it requests 5-10 recent signed agreements to see the team's positions in practice. More is better, and 20 gives a clearer pattern.